A team building a warehouse-robot dashboard is about to let engineers use Claude Code, and the lead worries that coding sessions will blur into the dashboard's API usage figures. She plans to set up a separate area and hand out keys herself.

Claude Platform does this for her. The first time an organization member signs in to Claude Code with a Claude Console account, Anthropic automatically creates the Claude Code workspace and adds that member. A workspace is a separate area for API usage within an organization, and this one isolates Claude Code's API keys, usage and rate limits from other workloads.

Later members join the same way when they sign in. Claude Code mints a per-user key there at sign-in, and keys cannot be created in it manually from the Console. Admins can cap its share of the organization's limits under Rate limits in the Claude Console.